Commands copied from the instructions keep finding nothing on a public library's cluster. The pods that connect Claude to the catalog search are there, yet lookups for their Deployment and Secret come up empty. The developer had installed the Helm chart under the release name `catalog`.

That name is the cause. When a Helm release of the Claude Enterprise MCP tunnel stack doesn't contain `mcp-tunnel`, the Deployment, Secret, and Job names start with `<release-name>-mcp-tunnel`. Here they begin with `catalog-mcp-tunnel`, which the documented MCP tunnel commands don't find.

Keeping `mcp-tunnel` in the release name avoids the prefix. A name such as `mcp-tunnel-3` qualifies, and it also stays clear of any existing install called `mcp-tunnel`, whose name shouldn't be reused. The chosen name then replaces `mcp-tunnel` in every command for that install.